"GitHub app required. Install the GitHub app to view analytics" is a message that can appear for Claude Code contribution metrics, the public beta feature that tracks GitHub shipping activity for Team and Enterprise organizations. It means that the Claude GitHub App hasn't been installed yet. A different case is an authenticated app with no data showing. There, confirm that the GitHub App is installed and that the team has started using Claude Code.